Failed and successful fetches on Claude Platform both arrive in a response with HTTP status 200, and a failed one doesn't end the turn, since Claude is given the error and continues. To count failures of the web fetch tool, read the response body. In each `web_fetch_tool_result` block, a nested `content` object whose `type` is `web_fetch_tool_result_error` reports a failure along with its `error_code`, while `web_fetch_result` reports retrieved content. The distinguishing field is `content.type`.

```json
"content": { "type": "web_fetch_tool_result_error", "error_code": "unavailable" }
```